**Matching a token a gateway received to its compliance event**

Given an identity token that reached a gateway or cloud provider from the Claude Code agent proxy, its `jti` claim is the key for locating the corresponding `ccr_agent_proxy_anthropic_oidc_token_minted` event in Anthropic's Compliance API. Comparing the claim with `mint_jti` is a mistake, since that field holds a different value. The match is possible only on live-session events with an `issuance_path` of `proxy_record` or `direct`, and only where the identifier was readable. On those events, the claim appears in `token_jti`.